# Triage questions: a Critical and a Low finding in Claude Security

A reviewer using Claude Security, which is in beta on Enterprise plans, has two open findings. One is unauthenticated remote code execution in an internet-facing service. The other is a timing side-channel.

**Why is the first finding Critical?**
It matches the typical example for that level. Critical means that anyone can exploit the issue over the network without logging in, without a victim doing anything, and without special conditions, and that the attacker can both read data and change it.

**Why is the second finding Low?**
This side-channel requires network proximity and thousands of requests. Low covers limited impact where the attacker needs a login or network proximity, plus special conditions outside the attacker's control.

**Where can the reviewer check the preconditions?**
"Why Claude believes it" covers the exploit scenario, its preconditions, and the impact. "How the attack works" describes how an attacker reaches and exploits the issue. "Evidence" cites files and line ranges by repository and names the branch and commit scanned. "What Claude found" explains why the issue matters, sometimes with an attack path diagram, and "How to fix" gives remediation guidance.

**The team decides to live with the Low finding. How is that recorded?**
It can be dismissed as an accepted risk. The other dismissal reasons are false positive, duplicate, or another reason. The remaining Resolution values are Marked fixed and Fixed by a merged pull request. Resolution and the optional Triage note show up only once a finding is resolved.

**Which integrations can resolve findings?**
The Claude Security API reads and resolves findings, as does the Claude Security connector (MCP) in Claude and Claude Code. A webhook can report each newly added finding.